**Changing or removing a Zoom chatbot message**

When a chatbot message needs to be changed or removed, the Zoom Chatbot API uses the same path template for both jobs, and the HTTP method decides which one happens:

```
PUT    /im/chat/messages/{message_id}
DELETE /im/chat/messages/{message_id}
```

The endpoint inventory in the Zoom plugin, a partner-built Claude plugin in Anthropic's `knowledge-work-plugins` GitHub repository, summarizes the PUT request as "Edit a Chatbot message", with operation ID `editChatbotMessage`. It summarizes the DELETE request as "Delete a Chatbot message", with operation ID `deleteAChatbotMessage`.